An unanswered permission request in Claude Managed Agents (beta) stays open when the client disconnects. Imagine the agent pausing on a tool call just before a Java process drops off. On return, the process finds that call among the listed past events. Three conditions mark it as pending: its evaluated permission is `ask`, no confirmation exists for it, and no result exists for it. The reconnecting client must allow or deny it exactly as it handles paused calls on the live stream. With the Anthropic Java SDK, the live loop does this by sending a `BetaManagedAgentsUserToolConfirmationEventParams` event.